# Troubleshooting: Unexpected Results from List Workspace Rate Limits

The entries below concern the Claude API endpoint `GET /v1/organizations/workspaces/{workspace_id}/rate_limits`.

**Groups or limiter types are missing.**
Check whether the request sets `include_inherited`. Its default is `false`, which restricts the response to groups and limiter types where the workspace has its own override of the organization's value. Add `include_inherited=true` to receive every group with organization-level limits that the workspace can see, even those without any override. Each group then lists its inherited values along with its overrides.

**No limit ever shows `organization` as its source.**
This has the same cause. A limit's `source.type` is `organization` when the workspace stores no override and the organization's value applies, and such values are returned only when `include_inherited` is `true`. A stored override is marked `workspace`.

**The list is short even with inherited values turned on.**
Look for a `limit` parameter. It caps the number of items per page at the value given, between `1` and `1000`, and a `next_page` that isn't `null` shows that more entries remain. Leaving `limit` out returns all remaining matches in a single page with `next_page` set to `null`.

**`models` is `null`.**
That is expected for any entry whose `group.type` is not `"model_group"`. For model groups, the field lists the model names that the limits apply to, aliases included.

**Two workspaces show different `models` for a group.**
The list covers the models that the queried workspace has access to, so it can differ from one workspace to another.